An advisor pairing lets an executor, the model doing the task, consult a second model. On Anthropic's internal agentic-coding benchmark, Claude Opus 5.5 executing at `high` effort with the released Claude Fable 5.1 advising scored 90.1% for $2.92 USD per attempt. Alone at `high`, Claude Opus 5.5 scored 88.4% for $1.38 USD. Measured against Claude Opus 5.5 alone at its default `medium` effort, the pairing gained 3.5 points for about 3.5 times the money.